Ines is a contractor who wants Claude to read two private repositories: a personal tool she owns, and a service belonging to her client's GitHub organization, which she doesn't administer.

The Claude GitHub App installation page on GitHub covers both cases for Claude's GitHub integration. She reaches it through the **here** link in the message Claude shows when it can't access a private repository. For her own tool, she grants access herself, choosing between all of her repositories and only specific ones. For the client's service, she requests access instead, and GitHub sends an email notification to the organization's administrators. After access to a repository is granted, she picks that repository again in Claude.